**Fallback idea: if billing the customer fails, resend with `bill_to: "self"` using the same customer access token. Any problem with that?**

The setting is right and the credential is wrong. In Claude Platform OAuth linked billing (beta), you can serve a refused customer at your own cost by sending the request again with `bill_to: "self"` in `billing_policy`, but it has to go out as your app's operator service account, not with a customer's access token. Requests that send `billing_policy` also need the beta header `user-profiles-billing-2026-10-01`.

Check whether the fallback is open to you at all. An organization that Anthropic has limited to billing customers can't pay for requests itself.